**Claude Tag**

Claude Tag is the current product for having Claude inside Slack. It gives a team one Claude identity, set up by an admin once for the whole team. Team and Enterprise plans include it. Setting up Claude Tag is the step that makes Claude answer in a Slack workspace. It is distinct from the Slack connector, which lets Claude in claude.ai search Slack content.